A product-manual chatbot uses prompt caching for its long reference text, yet the bill looks higher than the developer expected. So far the investigation has consisted of logging prompts and comparing them by eye.

Cache diagnostics is the Claude Platform feature to try. It is generally available (GA) on the first-party Claude API. A request opts in by including the `diagnostics` object, and no beta header is needed.

Whether the chatbot can use it depends on where the traffic goes. Amazon Bedrock and Vertex AI do not support cache diagnostics, even though both support prompt caching itself. Claude Platform on AWS and Microsoft Foundry are unconfirmed, since the feature's docs page lists neither. If the chatbot runs on one of those two, the developer should test a request with `diagnostics` there before building monitoring that depends on it.